Dmitri writes an adapter that sends model requests to either OpenAI or Anthropic, and one of his tools behaves badly when called twice at once. He wants to know how each provider turns off simultaneous calls, and whether Model Context Protocol (MCP) sampling has an equivalent.

MCP proposal SEP-1577 (created 2025-09-30), which added tools to `sampling/createMessage`, recorded both idioms. The OpenAI API uses the top-level param `parallel_tool_calls: false`. The Anthropic API uses `tool_choice.disable_parallel_tool_use: true`. The proposal preferred Anthropic's form because an unset value defaults to false, which means parallel calls are allowed.

That preference did not survive into the accepted design: the flag was removed from the sampling `ToolChoice`, leaving only `mode`. Dmitri can use each provider's setting in direct API calls, but SEP-1577 gives an MCP server no such switch. The SEP is a historical record; the current specification governs.